Someone building a sports-results collector is sketching what each browser action should send back to Claude and has drafted a rule: a picture for everything, plus a sentence when tabs change.

The browser use tool (`browser_toolset_20260801`) sorts its member tools, the individual browser actions, into three groups instead:

- `screenshot` and `zoom` are the only members that require an `image` block in their result.
- The four tab-management members, `new_tab`, `list_tabs`, `switch_tab`, and `close_tab`, return exactly one `browser_state` block, which reports browser details such as tab titles and URLs. No text or image accompanies it.
- Every other member returns a `text` block, holding either a short acknowledgment such as `Clicked element ref_2.` or the member's output.

The drafted sentence for tab changes has to go, and a picture after a click is optional, added beside the `text` block.